**Q: What arguments does `/telegram:configure` take?**

The `/telegram:configure` skill in the Telegram plugin from Anthropic's claude-plugins-official repository behaves in one of three ways, depending on what follows the command:

```
/telegram:configure
/telegram:configure <token>
/telegram:configure clear
```

Run bare, it shows the channel's status along with guidance on what to do next. Given a token, meaning the credential that BotFather issues for your bot, it saves that token to the `.env` file in the plugin's state directory. Given the word `clear`, it removes the token by deleting the `TELEGRAM_BOT_TOKEN=` line from `.env`. If that line is the only one in the file, the whole file is deleted.